**Q: My laptop doesn't have git on it. I figure `/maker-setup` from the cwc-makers plugin will just have Claude install git for me first, right?**

No, the command says the opposite. When `git` is not available, the cwc-makers `/maker-setup` command, which onboards a Code-with-Claude Makers Cardputer, tells Claude "don't install it." Claude is told to download the GitHub tarball, a compressed archive of the repository, for moremas/build-with-claude instead. The command's reasoning is that `curl` and `tar` ship out of the box with macOS, Linux and Windows 10+, so the tools for downloading and unpacking are already present. It gives one command line for macOS and Linux and another for Windows PowerShell, and both leave the files in a `build-with-claude/` directory.